The `code` key in the Claude apps gateway's `managed.policies[]` arrived with Claude Code 2.1.296 on October 9, 2026. It accepts the same settings as the `cli` key, and those settings are also applied in Claude Desktop's Code tab. The key has a second effect that depends on its neighbor: when `code` is set beside the `desktop` key, it turns on Claude Desktop's gateway mode.